A developer who posts `{"event":"test"}` by hand with curl to a Zoom chatbot's `/webhook` endpoint should expect the request to be rejected. Signature verification is the step where the server checks that an incoming webhook was signed, so that fake requests cannot trigger actions, and a manual curl call is expected to fail it. The Zoom plugin's Team Chat webhook guide, in the anthropics/knowledge-work-plugins repository, gives the expected reply as "Invalid webhook signature" and annotates it "this is correct!"